Hassan builds a bare container image for his team's coding sessions. The repository gets checked out, but he notices that nothing defines an author name or push credentials.

That's the default for the Claude Code self-hosted runner (public beta on Team and Enterprise plans): it manages repository checkouts but doesn't configure git identity or credentials. Since the operator controls the image and process environment, the operator controls git config, and there are two approaches.

Starting the runner with `--configure-git` makes it write the same identity and commit-signing config that Anthropic-hosted sessions use. Its SSH commit signing needs Git 2.34 or later, and the flag doesn't configure push credentials, which still come from the image.

The alternative is shipping git config in the image, setting identity and push credentials yourself. Hassan wants commits under his company's bot identity, so he chooses this one.